`/v1/agents`, the Claude Managed Agents endpoint for defining an agent (the stored configuration that sessions run from), takes its fields directly at the root of the request body. `model`, `system`, `tools` and the rest stand next to `name` as siblings:

```json
{
  "name": "Release notes writer",
  "model": "claude-opus-5-6",
  "system": "Summarize merged changes for end users."
}
```

No `agent:{}` sub-object surrounds them. A body that wraps these fields in such a key does not match the API's flat shape.